**Q: A user signed in to a plugin server from the Code tab and entered a secret setting for the plugin there. Will a full Claude Desktop 3P reset wipe those?**

It won't. In Claude Desktop on third-party (3P), sign-ins to plugin servers made in Code, and secret plugin settings entered in Code, are kept in Claude Code's own credential store. The device reset steps don't cover that store, so this data stays until you remove it separately. Claude Code in the terminal uses the same credential store, which matters if the user also works there. Sign-ins made outside Code are handled differently: on macOS they stay in the login keychain until the user disconnects each server or you revoke them at the server's authorization server.